In-Client OAuth is the Zoom Apps SDK authorization flow that uses `authorize()` together with `onAuthorized`. The Zoom plugin's troubleshooting guide says that when `authorize()` doesn't work, the app is using the wrong OAuth flow and should switch to this one. Two HTTP statuses cover the other authorization problems it lists. A 400 on the OAuth token exchange indicates a wrong redirect URI, which must match exactly in the Zoom Marketplace and in code. A 403 from the Zoom REST API indicates an expired token, fixed by implementing token refresh with `refresh_token`.